**Finding out why a workbook is heavy**

A workbook can be slow for reasons that are hard to see, such as a high formula count or pictures that are hidden. Anyone preparing such a file for Claude for M365, which does its work inside Excel, can check both with tools Excel already has. For the number of cells, formulas, and objects, open Review, Workbook Statistics. To track down hidden shapes and pictures, go to Home, Find & Select, Selection Pane.